A platform administrator set an environment variable so that his team's Claude Code installations use Claude Sonnet 5.5 as their Sonnet model. He then notices that the safety checks on tool calls in auto mode run on Claude Sonnet 5, and he suspects a typo in his configuration.

The behavior is intended. The checks come from the client-side auto mode classifier, the safety classifier that reviews the conversation in auto mode. Claude Code 2.1.288, released on October 2, 2026, changed this classifier to ignore an `ANTHROPIC_DEFAULT_SONNET_MODEL` pin that names Claude Sonnet 5.5 or Opus 5.5 and to use Claude Sonnet 5 instead.

He has nothing to correct. The change covers the client-side classifier and pins naming those two models, so on 2.1.288 or later, pointing `ANTHROPIC_DEFAULT_SONNET_MODEL` at Claude Sonnet 5.5 or Opus 5.5 does not move the classifier off Claude Sonnet 5.